A career-mentoring chat on Claude Fable 5 passes every stored message through a cleanup step that shortens long text and fixes spacing. The step touches everything in Claude's earlier turns, thinking blocks included. The product lead also asks whether mentors could see the model's complete, unabridged reasoning.

Both points had answers at the June 9, 2026 launch of Claude Fable 5 and Claude Mythos 5. The raw chain of thought was never returned by either model. The readable option was a summary, requested with `display: "summarized"`, since `thinking.display` defaulted to `"omitted"`.

The cleanup step needs an exception. In a multi-turn conversation that stayed on the same model, thinking blocks, the parts of a response that carry the model's thinking, had to be passed back unchanged. The developer stores them exactly as received and lets the cleanup skip them.